**MCPServer: the version 2 name for FastMCP**

`MCPServer` is the name that version 2 of the MCP Python SDK gave to `FastMCP`, the class that creates a Model Context Protocol (MCP) server in version 1. Because of the rename, this version 1 import fails on version 2:

```python
from mcp.server.fastmcp import FastMCP
```

A project of your own that uses `FastMCP` has to run on version 1. Install it with this package specifier, which holds the SDK below version 2:

```
"mcp[cli]<2"
```